Tomás maintains the back end for a music-lesson marketplace. His script asks Zoom every so often who is in a call, and he doubts that the minute counts it produces are good enough for billing.

The Zoom plugin's Minutes Calculation for Billing guide recommends webhooks for real-time tracking of Zoom SDK usage minutes. Its stated reason is that they are "More accurate than periodic API polling". With a webhook, the application exposes an endpoint that receives events, rather than checking the API on a timer.

The guide's Meeting SDK example does this with an Express route:

```javascript
app.post('/meeting-webhook', express.json(), (req, res) => {
  const { event, payload } = req.body;
```

It then routes `meeting.started`, `meeting.ended`, `meeting.participant_joined` and `meeting.participant_left` to handler functions and replies with status 200. Tomás can record starts, ends, joins and departures from those events instead of polling.